One year after the purchase date, any Claude Console credits still left from that purchase expire. An organization can't push that date back, and it can't get its money refunded, because no credit purchase is refundable. To see credits that lapsed, check Invoice history on the Billing page. Credits bought for Claude API usage in this way are subject to Anthropic's Credit Terms.